**Dummy "still there?" messages in a game-master bot**

A tabletop game app sends Claude filler messages while players debate, hoping the campaign notes stay cheap to reload. Each filler produces a reply nobody wants.

The Claude API has a cleaner tool: the pre-warming request, used as a keep-alive for the 5-minute prompt cache (the discounted store of a request's repeated prefix). Replay the previous request with `max_tokens` set to 0 and `stream` removed, since such a request cannot stream. The prefix must stay byte-identical, and the original headers go along, including any `anthropic-beta`.

```bash
jq '.max_tokens = 0 | del(.stream)' last_request.json | \
  curl https://api.anthropic.com/v1/messages \
    -H "x-api-key: $ANTHROPIC_API_KEY" \
    -H "anthropic-version: 2026-10-21" \
    -H "content-type: application/json" \
    --data-binary @-
```

This cURL call renews the cache's lifetime, returns no output, and costs little more than the cache read.